**Why `/login` turns away a publicly addressed gateway**

A gateway that Claude Code trusts is able to deliver settings that execute commands on a developer's machine. For that reason, signing in with `/login` fails when the gateway sits on a public address. The remedy is network placement: an internal load balancer or VPN in front of the server, plus a hostname whose resolution returns nothing but private IPs. This rule governs every Claude apps gateway deployment, apart from internal networks numbered from organization-owned public IPv4 blocks that have been declared as allowed.